An Anthropic representative is the contact for Readiness steps that a tenant administrator cannot complete alone. On the Readiness page of the Claude for Government tenant admin portal, some steps can be done only by Anthropic, such as adding credits or reactivating an organization. For these, the administrator contacts the representative to move the step forward.